**I copied our Go compaction request and swapped the edit for `BetaClearThinking20251015EditParam`. Everything else can stay as it was, right?**

One more line has to change: the beta. Your compaction request to the Claude API carries `compact-2026-01-12`, and that value belongs to compaction. The two clearing edits in the Anthropic Go SDK, `BetaClearThinking20251015EditParam` and `BetaClearToolUses20250919EditParam`, require `context-management-2025-06-27` instead. Update `Betas` on your `anthropic.BetaMessageNewParams` whenever you switch edit types:

```go
// compaction (BetaCompact20260112EditParam)
Betas: []anthropic.AnthropicBeta{"compact-2026-01-12"},

// clearing edits (thinking or tool results)
Betas: []anthropic.AnthropicBeta{"context-management-2025-06-27"},
```

The call itself stays the same. These are beta features, so the request still goes through `client.Beta.Messages.New`.